After a grant report goes out with a wrong attendance figure, a museum educator hears herself say, "The AI wrote that part." Her director had not known that AI was involved at all. She wants to keep using AI, but in a way she can stand behind. Diligence, one of the four competencies (the 4Ds) of the AI Fluency Framework in the Claude Academy course "AI Fluency: Framework and Foundations", addresses this situation. Diligence is the competency of ensuring responsible AI collaboration, which means accountability, transparency, and responsibility in work done with AI. Applied to her next report, accountability means owning the figures she submits, transparency means being open with her director about where AI helped, and responsibility means treating the finished document as her own work.